With a full resource name in hand, in the form `projects/<your-project-id>/locations/<region>/keyRings/<your-keyring-name>/cryptoKeys/<your-key-name>`, you can make a Google Cloud KMS key available to Claude Platform as a customer-managed encryption key (CMEK). The Claude Console dialog box takes a **Display name**, then the provider if it prompts for one (**Google Cloud KMS**, followed by **Continue**). It also displays an **Organization label** that your key must have. Put the name into **Key resource name** and click **Add**. The button that starts all this is **Add key**, under **Encryption keys** on the Data retention page.